**A live meter that shows meaningless numbers**

A front-end developer added a reasoning-token meter to a chat interface built on the TypeScript Agent SDK. It updates from each streamed assistant message, and the numbers bear no relation to how long the model worked.

The meter is reading from the wrong message. On streamed assistant messages, the `output_tokens_details` breakdown in `Usage` (the token statistics type) is a `message_start` placeholder, just as `output_tokens` is, and it carries no real count. The real value is in the result message's `usage`:

```typescript
// pass the result message's usage
function reasoningTokens(usage: Usage) {
  return usage.output_tokens_details?.thinking_tokens;
}
```

A zero there needs careful wording in the interface. On the result message, `thinking_tokens` reads `0` when the model or provider reports no breakdown, so zero does not prove that no reasoning took place. The field requires TypeScript SDK v0.3.228 or later.